**What do we actually get if we hook Gong up to Claude Tag? Our sales team keeps asking.**

Once an admin connects Gong to Claude Tag, Claude can pull call summaries and deal context from Gong. That works in any channel where the Gong connector is turned on, so a rep or manager in one of those channels can mention @Claude and ask about a call or an open deal without leaving the conversation. The connection is aimed at go-to-market work. A channel where the Gong connector is off doesn't get this access, so check which channels the connector covers before telling the team it's available everywhere.